**Review Comments on a Draft Onboarding Note for MCP Contributors**

A teammate drafted the following note for new contributors to the Model Context Protocol (MCP).

> SEP-994 is a protocol change, so existing implementations need updating. File roadmap ideas and community polls as GitHub Issues. Report bugs and broken CI jobs in GitHub Discussions.

**Comment 1: The first sentence misdescribes the document.** SEP-994, "Shared Communication Practices/Guidelines," is a Process-type SEP, one of MCP's numbered design documents. @localden authored it, it was created on 2025-07-17, it lists no sponsor, and its pull request is #1002. It defines the official contributor channels, the guidelines for their use and the processes for documenting decisions. It establishes new processes and does not affect existing protocol functionality.

**Comment 2: The second sentence names the wrong channel.** Roadmap planning, community polls and consensus-building belong in GitHub Discussions, the channel for structured, long-form discussion. Announcements, release communications and feature requests with context and rationale go there too.

**Comment 3: The third sentence has the opposite error.** Bug reports and CI/CD or infrastructure problems are actionable items, so they go in GitHub Issues. The note should add that bug reports come with reproducible steps. Documentation improvements, release tasks and milestone tracking are also handled in Issues.

**Suggested rewrite:**

> SEP-994 sets community communication processes and leaves protocol functionality unchanged. Take roadmap planning and polls to GitHub Discussions. File reproducible bug reports and CI/CD problems as GitHub Issues. The guidelines are published at https://modelcontextprotocol.io/community/communication.